Error handling comes after the loop, not inside it, when Go code auto-pages through an Anthropic organization's members with the Claude Admin API. The loop condition only says whether to continue, so a separate `users.Err()` check follows it. The iterator that works this way is created by `ListAutoPaging` on `client.Beta.Organization.Users`, found in Go SDK releases from August 26, 2026 on, and `users.Current()` reads each member.

```go
params := anthropic.BetaOrganizationUserListParams{Limit: anthropic.Int(10)}
users := client.Beta.Organization.Users.ListAutoPaging(ctx, params)
for users.Next() {
	fmt.Println(users.Current())
}
if err := users.Err(); err != nil {
	// handle the error
}
```